**Q: Do months of spending subscription API credits build history toward a higher usage tier?**

They don't. The monthly Claude API credits included with Claude Max, Ultra, and Team plans don't count toward moving an organization to a higher usage tier, however many billing cycles of them you use.

Their only effect on the tier is a minimum that comes with linking a Claude Console organization to an eligible plan. The organization moves up to at least the Start tier, or to at least the Build tier if its monthly credits are over $200 USD. Apart from that minimum, claiming the credits leaves the organization's usage tier as it was.